Real-time detection that spans both Claude chat and Claude Code in a Claude Enterprise organization is available for three threats: prompt injection, data exfiltration, and agentic misuse. The same platform combines visibility, enforcement, and forensic investigation for every Claude surface. That platform is Straiker, which is integrated with the Claude Compliance API. For Claude Enterprise, the API provides chats, uploaded files, and projects, plus Claude Code session content from the CLI and Claude Desktop.